A developer at a travel startup built an agent environment and told a colleague to use it, but the colleague says it does not appear for her. He wants to check who is able to see it.

The place to look is the `scope` attribute of the `anthropic_beta_environment` data source in the Anthropic Terraform provider (public beta). This read-only String gives the environment's visibility scope and has two available values. "organization" means the environment is visible to all accounts. "account" means it is visible only to the owning account. If the output below reads "account", only the account that owns the environment can see it.

```hcl
variable "environment_id" {
  type = string
}

data "anthropic_beta_environment" "shared" {
  environment_id = var.environment_id
}

output "visibility" {
  value = data.anthropic_beta_environment.shared.scope
}
```